**Test fixtures for an endpoint that isn't connected yet**

Before connecting a film production scheduling agent to the studio's model gateway, a developer wants unit tests for the endpoint that will vouch for each conversation. The agent runs on a self-hosted Claude Managed Agents server with the `oauth_exchange` credential supplier, where this endpoint is called the assertion callback.

The server sends a `POST` request with a body like this:

```json
{
  "version": 1,
  "purpose": "inference",
  "session": {
    "id": "sesn_011CZkZAtmR3yMPDzynEDxu7",
    "agent_id": "agent_011CYm1BLqPXpQRk5khsSXrs",
    "environment_id": "env_01595EKxaaTTGwwY3kyXdtbs"
  },
  "principal": {
    "issuer": "https://login.example.com/oauth2/default",
    "subject": "00u1a2b3c4d5e6f7g8h9"
  },
  "request_id": "req_011CSHoEeqs5C35K2UUqR7Fy"
}
```

The expected answer has status `200` and this body:

```json
{ "assertion": "<signed JWT>", "reuse": "session" }
```

The assertion is the signed statement that the server exchanges for a gateway access token. The callback should ignore fields that it doesn't know, so include a test that adds an unfamiliar field and still expects status `200`.